**Design Note: Specifying Financial Deliverables for Claude**

The last phase of a financial analysis workflow in Claude is Create, which follows data retrieval from enabled integrations and analysis of that data. In this phase Claude can generate investment memos, presentations, financial models and interactive dashboards. Three specifications show how audience and format are matched.

**Memo in Word.** A single-company analysis ends in a 2-page memo formatted as a Word document. The request names its parts: an executive summary with the investment recommendation, a business overview with segment analysis, financial performance, valuation using fair value compared to current price, and key risks. The memo synthesizes the earlier analysis into one structured document for initial screening or committee review.

**Deck in PowerPoint.** A comparison of sector peers ends in a presentation for investment committee discussions or client meetings. The request assigns content to each of 6 slides:

1. Title slide
2. Market overview with sector growth
3. Comparative metrics table ranking the companies
4. Growth trajectory charts of quarterly revenue trends
5. Valuation comparison with P/E and PEG (P/E relative to growth) ratios
6. Investment recommendation highlighting the most attractive opportunity

**Interactive dashboard.** A portfolio performance review examines an existing portfolio for quarterly reporting. Its output is an interactive dashboard meant for internal review or client reporting. A concentrated technology portfolio is one example, and the approach scales to any holdings for which data is available.